**Just heard the term "workload authorization grants." What problem do they solve, and can I start using them right away?**

They let an agent authenticate under its own identity. Anthropic launched workload authorization grants in beta on December 8, 2026, for Claude Managed Agents on the Claude API, as part of agent identity. With them, an agent can call an OAuth-protected MCP server as itself, and you have no secret to store for that connection.

There is a step before you can use them: the launch required requesting access. The form is at https://claude.com/form/workload-authorization-grants.